The `tres-invoice-bill-matching` skill, part of the TRES Finance plugin for Claude Code, has a rule for choosing which sub-transaction (a `children` entry of a TRES transaction) to match against an ERP invoice or bill. Claude is told to skip gas and to skip internal transfers. It should prefer the sub-transaction that has the user's wallet on one side and an external counterparty on the other. If more than one qualifies, as with a swap that has multiple legs, Claude presents them and lets the user pick one.